The before-and-after illustration for client-side SDK compaction, the deprecated summarizing option in the TypeScript and Ruby tool runners for the Claude API, contrasts two message arrays. The first approaches 100k tokens: a user request to analyze files and write a report, followed by more than 50 exchanges of assistant text and `tool_result` blocks. The second is about 2–3k tokens and holds one message, shown abbreviated here. Server-side compaction is the recommended alternative.

```json
[
  {
    "role": "assistant",
    "content": "# Task Overview\nThe user requested analysis of directory files to produce a summary report..."
  }
]
```